Deciding how to model documents in Couchbase involves choosing where document boundaries fall and which access patterns to use. The Couchbase plugin for Claude has a skill for these design decisions, and it bases them on real cluster data reached through the Couchbase MCP server. That skill is named `couchbase-data-modeling`.